Olivia is a cloud architect whose workloads reach Claude through cloud-platform identities, and she wants to see which cloud each line of spend came through. Grouping the Claude API's Get Cost By Dimension endpoint by actor answers this. The endpoint is in beta:

```http
GET /v1/organizations/analytics/cost?starting_at=2026-09-01T00:00:00Z&group_by[]=actor&actor_types[]=federated_actor
anthropic-beta: analytics-usage-cost-2026-08-24
```

Each `federated_actor` has a `provider`, the trusted provider that asserted the caller's identity. Its `type` decides the other fields:

- `aws`: `account_id`, the AWS account the organization is bound to, and `signed_principal`, the AWS-signed ARN of the IAM principal that made the requests
- `azure`: `subscription_id`, the bound Azure subscription
- `gcp`: `project_number`, the bound Google Cloud project
- `oidc`: `issuer`, the federation issuer's URL, which can be null

Olivia's parser switches on `provider.type` before reading those fields. A member who sees only some workspaces gets a null actor for federated usage.